**CircleCI MCP Server: pipeline health and efficiency**

The CircleCI MCP Server, CircleCI's hosted connection between Claude and a user's CI/CD pipelines, supports work that goes beyond troubleshooting individual runs. Its Claude marketplace listing describes two such tasks. Claude can identify underused resource classes, which helps the user right-size compute and control costs. Claude can also list the artifacts that builds produce, so build outputs can be retrieved without hunting through the UI.